**Q: Requests in Claude Code keep dying with `API Error: 400 Invalid effort level`. Fix?**

Try two things, in this order.

1. Update Claude Code to v2.1.314 or later, then restart it.
2. If requests still fail after the update and restart, look at `CLAUDE_CODE_EXTRA_BODY`. Should it contain an `output_config.effort` key, take that key out.

Don't confuse this error with the message `Your organization limits effort for <model>`. That one tells you your organization has capped the effort level for a model, and the remedy is different: have an organization admin raise the limit, and restart Claude Code afterward.